A sales coordinator notices that a customer's inquiry states payment terms but says nothing about freight. He wonders whether the quote will quietly assume an answer.

In Claude for Manufacturing, the quote-build skill tells Claude to read the commercial terms on the intake form (the record of the customer's inquiry): payment, freight, packaging and liability. A stated term, like this payment term, goes into the quote as given. For a null term, like freight, Claude quotes against the plant's standard for that term, names the assumption on the exclusions list, and keeps the row in the missing register instead of filling it in silently.

If the `customer-inquiry-intake` skill had flagged the payment term as clashing with the plant's standard, Claude would carry that flag onto the exclusions list too. The skill notes that such a clash does not resolve itself by arriving at the quoting step.